**Sequence: the website step within smb-onboard's time budget**

Onboarding in Anthropic's Small Business plugin is handled by the smb-onboard skill, and it should finish in 15–20 minutes even when Claude reads the owner's website. The skill's website-research reference, found in the anthropics/knowledge-work-plugins repository, is to be read before the site is fetched. The step then unfolds in this order.

**Before fetching.** Claude is given the goal: use the site to replace interview questions it already answers. Adding a research phase on top of the interview is explicitly not the aim.

**While reading.** Claude looks at the homepage and a few pages linked from it, three or four in total. Alongside business details, it picks up the words the business uses for its own work. These feed the file `shared/voice-profile.md` directly, since they are real copy in the owner's own hand and are available even before any email has been read.

**After reading, before storing.** Claude is told always to show the owner what it found at this point, with nothing yet saved. The summary has to be short, on the grounds that a wall of extracted facts would be worse than the interview it was meant to replace. The reference's sample summary opens with "Read your site." and ends with a question: "Anything off, or should I use that for your reports too?"

**After the owner has seen it.** Storage comes only once the draft has been shown, so the owner has a chance to respond before the findings are kept.